`axt-verify` takes its credential, a Compliance Access Key, from one place only: the `ANTHROPIC_COMPLIANCE_ACCESS_KEY` environment variable. Flags and files are never read for it. This tool is Anthropic's verifier for the Access Transparency transparency log (beta), and its `run` command belongs in a scheduler, at least daily. An hourly schedule is also reasonable.

```bash
export ANTHROPIC_COMPLIANCE_ACCESS_KEY="<your Compliance Access Key>"
axt-verify --org 25f6429a-3293-49bf-afed-cb312911554b \
  --state /var/lib/axt-verify/25f6429a-3293-49bf-afed-cb312911554b.state \
  run
```